**Reasoning first, verdict second: grading RAG answers with Claude**

To grade a RAG (retrieval augmented generation) system's answers, one model can compare each Generated Answer against a reference Correct Answer, write out its reasoning, and then give a true or false verdict. The Claude Cookbook's RAG guide of July 2, 2024 did this in its end-to-end evaluation, recorded with Claude 3.5 Sonnet as the judge. The reasoning goes in `<explanation>`, the verdict comes after it in `<is_correct>`, and `<content>` wraps both. A failing grade looks like this:

```xml
<content>
<explanation>The Generated Answer is incorrect. ...</explanation>
<is_correct>false</is_correct>
</content>
```